Order matters for a Claude Platform vendor whose customers apply to Anthropic for zero data retention (ZDR): traffic gets separated first. The exception is a vendor using only a model that Anthropic gave a later date for. Otherwise, end customers lacking approval would receive ZDR in any workspace without 30-day retention, the Default Workspace included, because ZDR access to the covered models turns on in all of those workspaces on acceptance of the Platform Zero Data Retention terms.